A client that waits for text, an app that streams summaries, and a LiteLLM integration should all display progress and guard against timeouts on Claude Opus 5.6. That holds for Messages API code from Claude Opus 4.1, 4.5, 4.6, 4.7, 4.8, 5, or 5.5, and from Claude Sonnet 5 or 5.5. For all of those except Claude Opus 5.5 and 4.1, the migration includes one more step, which is explicitly setting the effort level.